**Checklist before routing live customer traffic into a workspace our admin just created for the ZDR split?**

Start from the fact that a new Claude workspace copies nothing from your other workspaces' settings. Whether it's meant for end customers eligible for zero data retention (ZDR) or for the ineligible group, review these first:

- Its spend limits and rate limits.
- Its data residency settings, if you use US-only inference.

One more item depends on how you contracted. If your company signed ZDR terms outside the Verification Portal, talk to your Anthropic account team before sending any traffic through the new workspace. These checks apply where traffic is separated by workspace: the Claude API, Claude Platform on AWS, and Claude Models on Google Cloud (Anthropic managed).